**Q: My handler for Claude's browser `key` action received "Backspace Backspace". Is that supposed to be a chord?**

It's a sequence: press Backspace, then press it again. For the `key` member of `browser_toolset_20260801` on the Claude API, `text` comes in three forms. A lone name such as `"Enter"` is one key, names joined by `+` such as `"ctrl+a"` make a chord, and names separated by spaces are a sequence. An optional `repeat` runs from 1 to 100 and defaults to 1:

```json
{ "text": "Backspace", "repeat": 5 }
```

Don't apply this parsing to the `type` member, whose `text` is a literal string typed at the current focus. Check `repeat` in your own code, because the API doesn't enforce the range.